`OfBash`, `OfRead`, `OfWrite`, `OfEdit`, `OfGlob`, `OfGrep`, `OfWebFetch` and `OfWebSearch` are the arms of `BetaManagedAgentsAgentToolConfigParamsUnion` in Anthropic's Go SDK. The union represents one `configs` entry, meaning a per-tool override in the Claude Managed Agents toolset `agent_toolset_20260401`, and each arm corresponds to one of the eight built-in tools. An entry for `web_fetch` sets `OfWebFetch` to a pointer to that tool's params struct, with `...` standing for its fields:

```go
BetaManagedAgentsAgentToolConfigParamsUnion{OfWebFetch: &anthropic.BetaManagedAgentsWebFetchToolConfigParams{...}}
```